An IT administrator is preparing notebooks for six colleagues who will take the Claude Academy course "Claude with Google Cloud's Vertex AI". Her habit is to upgrade everything to the latest release before training starts, and she is tempted to swap in a newer Claude model and drop the version limit on the package.

For this course she should leave both alone. It pins the Anthropic Python SDK below version 1 and uses one model from start to finish:

```bash
%pip install "anthropic[vertex]<1"
```

```python
model = "claude-haiku-4-5@20251001"
```

The reason shows up in later lessons. They teach settings such as temperature and prefilled assistant messages, and newer models and package versions reject those settings. Keeping `claude-haiku-4-5@20251001` and `anthropic[vertex]<1` lets her colleagues use those settings when they reach the lessons.